To classify an existing Claude ticket routing deployment, trace what causes the routing code to run. If a schedule sets it off and the code then retrieves the latest tickets, the work begins on your side and the integration is pull-based. If the cause is a webhook event arriving from the support ticket system, the work begins on the ticket system's side and the integration is push-based.